# Design note: tightening tool schemas during a Claude Sonnet 5.6 conversation

**Context.** Our agent loop on the Messages API once forced a tool call. On Claude Sonnet 5.6 it instead sends `tool_choice: {"type": "auto"}`, states in the prompt when the tool applies, and handles replies that contain no call. The remaining work is to mark the tool `strict: true` and add `additionalProperties: false` to every object in its schema, staying within the JSON Schema subset that strict tool use supports.

**Which tools change.** Only those that need strictness. The MCP, computer use and browser use toolsets stay as they are, since they don't accept `strict`.

**The conflict.** Changing a tool's schema in a running conversation counts as an edit. When a thinking block is sent back, the API verifies that the system prompt, tools and earlier messages ahead of it are unchanged. By default on Claude Sonnet 5.6, failing this prefix check gives a 400 error.

**Decision.** New conversations start with the new schemas. A running conversation that can't avoid the edit sends the beta header `thinking-binding-controls-2026-08-01` and keeps this configuration until it ends:

```json
{
  "model": "claude-sonnet-5-6",
  "max_tokens": 16000,
  "thinking": {
    "type": "adaptive",
    "block_binding": { "prefix_mismatch_behavior": "drop_block" }
  },
  "messages": [{ "role": "user", "content": "..." }]
}
```

**Consequences.** The API removes the thinking blocks that fail the check and reports them in `input_transformations`, an array at the top level of the response. We log that array to see which conversations lose blocks. Because dropping blocks can raise output tokens, `"drop_block"` is a stopgap here, and the lasting design is an append-only history.